**`resources/directory/read` does not extend a retained manifest**

`resources/directory/read` gives a Model Context Protocol (MCP) host a live view of a directory, but that view does not change what belongs to a skill. Under the Skills extension, hosts MUST NOT treat the result as extending the retained manifest, the file list kept from the entry used to load the skill. They also MUST NOT expose newly listed files as part of the skill. Access to those files requires an entry refresh and any required user approval.